`default_config: {permission_policy: {type: "auto"}}` applies the `auto` permission policy to the agent toolset of Claude Managed Agents. In the Ruby SDK it belongs inside the `tools` entry whose `type` is `agent_toolset_20260401`, passed to the beta method `client.beta.agents.create`. With this policy set, a tool call can pause for approval. The application therefore needs an event loop on the session's stream that answers paused calls, and that loop answers `deny` when the run is unattended. It must never answer `allow` to every call.

```ruby
tools = [
  {
    type: "agent_toolset_20260401",
    default_config: {permission_policy: {type: "auto"}},
    configs: [
      {name: "web_fetch", enabled: false},
      {name: "web_search", enabled: false}
    ]
  }
]
```